**Frequent disconnections of a Zoom meeting bot**

Repeated drops during a meeting, ending with the bot giving up, have four suggested remedies in the Zoom plugin's Meeting SDK Bot (Linux) guide. Two concern the host: check the server's network stability, and watch CPU and memory, since a shortage of resources can cause disconnects. Two concern configuration: on a slow network, lengthen the backoff's base delay with `reconnect_base_delay_ms`, and allow more tries, such as 5 rather than 3, with `reconnect_max_attempts`.

```cpp
if (reconnectionAttempt >= config.reconnect_max_attempts) {
    cerr << "[RECONNECT] Giving up after "
         << reconnectionAttempt << " attempts" << endl;
    cleanup();
    notifyFailure("Max reconnection attempts exceeded");
    return;
}
```